The sales team at a furniture retailer asks for Claude to go quiet in its Slack channel. The engineer's first idea is to delete the channel from the Terraform configuration, reasoning that a channel that's gone can't have Claude in it.

That plan can backfire. A channel removed from Claude Tag inherits whether Claude is on, so Claude can come back. Removal also deletes the channel's settings, sessions, and memory for good. The fitting move with Anthropic's Terraform provider is to keep the resource and set `enabled = false`:

```hcl
resource "anthropic_beta_claude_tag_slack_channel" "sales" {
  slack = {
    workspace_id = "T01ABCD2EFG"
    channel_id   = "C0123456789"
  }

  settings = {
    enabled = false
  }
}
```

The engineer leaves any other wanted settings in `settings` and runs `terraform apply`. The provider calls the Claude Tag API, a beta available only to Claude Enterprise organizations.